**Q: My understanding is that the competitive-analysis skill from anthropics/financial-services only runs inside PowerPoint. I mostly use chat, so am I out of luck?**

A: No, it works in both places. The `competitive-analysis` skill in Anthropic's anthropics/financial-services repository supports the PowerPoint add-in and chat alike. In the add-in, the deck is open live and Claude builds slides straight into it. In chat, Claude generates a `.pptx` file, or builds into one that you uploaded. The skill tells Claude to work out which environment it is in before it starts, because, in its words, "the mechanics differ, the workflow doesn't." The scoping questions, outline approval and deck standards apply the same way in either one.